Guests using a hotel concierge kiosk wait several seconds while the agent checks restaurants, tables and taxis. To fill the silence, the developer took Claude's reasoning from between those lookups, cut it to one sentence, and showed it on the screen. The result reads like private deliberation, when all that guests need is something like "Checking table availability."

The text being trimmed comes from interleaved thinking, the reasoning that Claude does between tool calls, which can be read on the Messages API by setting `display` to `"summarized"` in the `thinking` parameter. That suits a developer who wants to read the reasoning itself. The kiosk has a different need, and Claude Platform has a separate feature for it: progress updates. They are the feature to use when users should see a status line between tool calls and no reasoning on screen.